**Q: I usually open my Slack posts with some background and get to the main thing a few lines down. What does the slack-messaging skill recommend, and why?**

It recommends the reverse order. The slack-messaging skill, part of the partner-built Slack plugin in the anthropics/knowledge-work-plugins repository, opens its message structure guidelines with "Lead with the point" and says to put the most important information in the first line. Its reason concerns how messages get read: many people see Slack on mobile or in notifications where only the first line shows. If your key information sits several lines down, readers in that situation will not see it in the notification.